**If I tell an AI exactly what to do and it does it, what is that called in Claude Academy's AI Fluency course?**

That is Automation. The course "AI Fluency: Framework & Foundations" defines Automation as the way of engaging with AI in which the AI completes specific tasks based on your instructions. You state the task, and the AI carries it out. It is one of three modes the course presents. The other two are Augmentation, where you and the AI work together as creative thinking and task execution partners, and Agency, where you configure the AI to work independently on your behalf.